A school administration app gives Claude separate instruction folders for report cards, attendance records and permission slips. In a hurry, the developer summarized them as "Helps with documents", "Processes data" and "Does stuff with files". Reading the three lines later, she cannot say which folder handles report cards.

Those exact phrases are Anthropic's examples of vague Agent Skill descriptions to avoid. Claude chooses among Skills using the `description` field in each `SKILL.md`, and none of these lines names a specific task, a key term or an occasion for use.

She should rewrite each one to state what the Skill does and when it applies:

```yaml
description: Drafts student report cards from grades and teacher notes. Use when the user mentions report cards, term grades, or progress reports.
```